Between the moment a member attaches a covered file on claude.ai and the moment it proceeds or is refused, four things happen. Anthropic compares the file with the size limit, then reads its sensitivity labels, then sends the AI security server a file frame (the request describing the file) while holding the upload, and the server replies with its verdict. The conditions are that **Check files** and **Enforce verdicts** are both on, shadow mode isn't in effect, and the upload falls inside the rollout percentage. These six steps make up a file check, the Inference hooks beta for Claude Enterprise.